**Implementation walkthrough: a Python classifier for unfinished Claude API turns**

An agent that combines server tools (run by Anthropic) with client tools (run by its own code) has to decide what each response asks of it. The function below works on the response's JSON as a dictionary.

```python
def classify(resp):
    if resp["stop_reason"] == "pause_turn":
        return "continue_paused_turn", []
    if resp["stop_reason"] != "tool_use":
        return "other", []
    blocks = resp["content"]
    answered = {b["tool_use_id"] for b in blocks if "tool_use_id" in b}
    pending = [
        b for b in blocks
        if b["type"] in ("server_tool_use", "mcp_tool_use")
        and b["id"] not in answered
    ]
    return "run_client_tools", pending
```

The first branch separates the two relevant stop reasons. `pause_turn` says that the API paused its server-side agentic loop during a long-running turn. `tool_use` says that a client tool was called, possibly next to a server tool that has not run.

The `pending` list is computed by comparing IDs because the response offers no other marker. It covers `mcp_tool_use` blocks from the MCP connector, which behave the same way, and skips calls whose result block is already present.

What a pending entry means depends on who issued the client call:

- **Claude called the tools directly.** The server tool is deferred. The assistant turn stays open, the `tool_result` blocks are attached to it, and the next response starts with the result block for the pending `id`, then new content and a fresh `stop_reason`.
- **The client `tool_use` block's `caller` field names a `code_execution` block.** This is programmatic tool calling: running code made the call and is paused. The `tool_result` blocks resume it, and the request must also pass back the `id` from the response's `container` field. The `code_execution` result appears only when the code completes, possibly several rounds of tool results later.